A consultant whose Gmail is scanned for invoices every few minutes wonders whether the same message gets handled again on each pass. He has started jotting down which emails were already tagged so that he can compare.

He can drop the notes, because the Accounting Email Listener keeps its own record. This Python script, in the email-agent demo of the anthropics/claude-agent-sdk-demos repository, writes the IDs of the emails it has processed to a file named `processed_emails.json`. It uses that record to avoid duplicate labeling when it applies the 'finance' label. If the consultant suspects a tracking issue, `processed_emails.json` is the place to check. The listener creates the file itself, and it belongs in `.gitignore` along with `credentials.json` and `token.pickle`.